A coding assistant that needs the Text editor and Bash tools, structured outputs, and prompt caching can get all four from Claude in Amazon Bedrock. Thinking and citations work there as well, and tool use extends to the Memory, Computer use, and Browser use tools. One supported feature, Resumable Messages, is in beta. The requests are Messages API calls to the path `/anthropic/v1/messages` on the endpoint named `bedrock-mantle`.